**What to send back after a tab opens, closes, switches or is listed**

An executor (the application code that carries out Claude's browser calls) might be tempted to confirm a tab switch with a sentence or a screenshot. With the Claude API's browser use tool, `browser_toolset_20260801`, neither belongs in a successful tab management result. Text is left out, images are left out, and a single structured report of the tabs goes in. That report is the `browser_state` block, and `new_tab`, `list_tabs`, `switch_tab` and `close_tab` each return one of it, no more and no fewer, when they succeed.